Say you want an agent to use your issue tracker's tools through a Model Context Protocol (MCP) server at `mcp.example.com`. Self-hosted Claude Managed Agents checks the host when the agent is saved and rejects an unlisted one with status `400` and the text `MCP server URL host "{host}" is not allowed`. Edit the settings file first, adding the port if the host also runs other services:

```yaml
mcp:
  allowed_hostnames:
    - mcp.example.com:443
```

After the change is applied, give the agent the server's URL with the MCP connector.